**What counts as a "miss" on the prompt cache line in Claude Code's `/usage`, and can I find out why it happened?**

*Mine says `2 misses (last 6m 10s ago, 310.2k tokens re-cached)` and I can't decode it.*

On the `Prompt cache (main)` line, available in Claude Code v2.1.251 or later, a miss is a request that processed content again even though the cache already held it. Your example means two such requests occurred, the latest 6 minutes 10 seconds ago, and together they wrote 310.2k tokens back to the cache.

Starting with v2.1.260, Claude Code also names a probable reason for the last miss, such as `likely cause: tool definitions changed`. That text appears only when Claude Code can identify a likely cause.